**Q: Loving the files-in-git approach for Claude Managed Agents. Should I write my sessions as files too and sync them with the `ant` CLI?**

Keep sessions out of the repo. Managed Agents divides the work into a control plane and a data plane. Agents and environments are the control plane: relatively static resources that you define as files and manage with the `ant` CLI, syncing through `ant apply`. Sessions are the data plane. A session is a stateful interaction with an agent that produces an event stream, and because it's dynamic, your application drives it through the SDK. In Python:

```python
session = client.beta.sessions.create(
    agent=AGENT_ID,
    environment_id=ENVIRONMENT_ID,
)
```

The two IDs refer to the agent and environment that you manage with `ant`.